# Decision Guide: Which Connector Fits in Anthropic's HR Plugin?

This guide covers four connector categories of the HR plugin (`human-resources`) in Anthropic's knowledge-work-plugins repository. A connector is an MCP (Model Context Protocol) server, and plugin files refer to each category by a placeholder such as `~~email`.

**If your mail runs on Gmail or Microsoft 365,** the plugin already includes a server for it. These two are the included servers for `~~email`, and no other options are listed for that category.

**If your knowledge base is Notion or Confluence,** an included server covers it, because `~~knowledge base` comes with Notion and Atlassian (Confluence). Teams on Guru or Coda will find those products listed as other options.

**If you want to connect an applicant tracking system,** expect no included server for `~~ATS`. The options the plugin names are Greenhouse, Lever, Ashby and Workable.

**If you want to bring in compensation data,** the situation is the same. The `~~compensation data` category includes no server, and its listed options are Pave, Radford and Levels.fyi.

**If your product is on none of these lists,** check whether it has an MCP server. The repository's plugins are tool-agnostic, meaning that they describe workflows by category (HRIS, ATS, email and so on) rather than by specific product. The `.mcp.json` file pre-configures particular servers, but any MCP server in the same category works.

**If you connect nothing,** the plugin's commands still work standalone when you provide the context and details.